**Cross-model reference pages under `/docs/en/about-claude/`**

Some questions about a Claude model are best answered by pages that span the whole lineup. Three such pages share the path `/docs/en/about-claude/` on platform.claude.com, and each handles one subject.

| Page | Address after `https://platform.claude.com/docs/en/about-claude/` | Subject |
| :--- | :--- | :--- |
| Pricing | `pricing` | Cost |
| Model IDs and versioning | `models/model-ids-and-versions` | How model IDs work |
| Model deprecations | `model-deprecations` | Lifecycle status and retirement commitments |

Claude Fable 5.1 shows how the three are used. Its base price is $10 per million input tokens and $50 per million output tokens. The Pricing page gives the full price list, which includes batch discounts and prompt caching rates. The caching rates deserve a direct look because a cache read is priced differently from model to model: it costs 2.5% of the base input price on Claude Fable 5.1 and 5% on Claude Opus 5.6.

A model ID is the string that identifies a model on a platform. Claude Fable 5.1 is `claude-fable-5-1` on the Claude API and `anthropic.claude-fable-5-1` on Amazon Bedrock. "Model IDs and versioning" explains how such IDs work, together with aliases and pinned snapshots.

The status of Claude Fable 5.1 is Active (legacy), with retirement not sooner than September 1, 2027. "Model deprecations" collects this kind of information, status and retirement commitments, for every Claude model in one place.